**Small-budget rules for a Claude latency search**

The small-budget rules adapt a measured latency search, which compares many speed changes on an eval, to limited funds. Work begins with whatever lowers the cost of later runs, such as caching where input tokens dominate what a run costs. The slice of tasks may shrink, but the side-by-side baseline (the current setup running alongside the candidates) is never dropped. A budget that can't reach the final re-run is flagged at the start, and the report gives directions with rough sizes: which are solid, which are hints, and the cost of settling each.